**Q: How can I pull only the unresolved highlight comments on a Confluence page, and where do those comments live in the API?**

Confluence calls comments anchored to highlighted text inline comments. The confluence-api skill in Anthropic's claude-tag-plugins repository lists `GET /api/v2/pages/{id}/inline-comments` for the ones on a single page. Its `resolution-status` param accepts `open`, `resolved` or `dangling`, and `open` is the value for your case:

```
GET /api/v2/pages/{id}/inline-comments?resolution-status=open
```

The general collection is `GET/POST /api/v2/inline-comments`. A POST body there includes this object:

```
inlineCommentProperties: {"textSelection","textSelectionMatchCount","textSelectionMatchIndex"}
```

The skill's reference also notes that inline comments are created from the editor, and that the API can read and reply to them but can't anchor a new selection.